/brand-review is one of the skills in the Marketing plugin for Claude. It reviews content against three references: your brand voice, your style guide and your messaging pillars. It sits alongside /draft-content, the plugin's skill for drafting, in Claude Academy's "Create on-brand content" workflow for Claude Cowork.